**When a downloaded chat image keeps its format and metadata**

Embedded location data and Content Credentials survive in a downloaded chat image when the file delivered is the original. In the Claude Compliance API, that happens for images whose creation date is December 15, 2026 or later, measured in UTC; they arrive in the format they were created in. Should the original be unavailable, a JPEG copy usually stands in for it even after that date. The endpoint with this behavior is "Download file content", `GET /v1/compliance/apps/chats/files/{claude_file_id}/content`.